**Notes to the macOS Session Join Pattern**

The macOS Session Join Pattern, the Zoom plugin's Swift example for joining a Zoom Video SDK session, comes with two notes. The first reads "Keep media start/stop tied to session callbacks." The second reads "Handle desktop device switching and permission denials cleanly." They accompany a function that fetches a token, joins a session and then starts video and audio.